**A flowchart whose meaning is in the arrows**

A process flowchart inside a PDF carries its meaning in boxes and arrows. You can still ask an active Claude model like `claude-opus-5-6` what the flowchart shows, because the model gets a picture of the whole page next to the page's words. The same goes for charts and other non-textual material. This comes from PDF support in the Claude API, which builds on Claude's vision capabilities and shares the limitations that apply to other vision work.